**`CLAUDE_CODE_AUTO_MODE_SERVER=0` in Claude Code**

`CLAUDE_CODE_AUTO_MODE_SERVER` is a Claude Code environment variable, and setting it to `0` keeps auto mode using its built-in classifier. The value became important in Claude Code 2.1.319 (November 6, 2026), which changed auto mode for sessions with telemetry or feature flags off, including sessions behind LLM gateways. In those sessions, calls the server can't check were now asked about or denied, and auto mode stopped falling back to the built-in classifier. Bedrock, Vertex and Foundry were unchanged.

```bash
CLAUDE_CODE_AUTO_MODE_SERVER=0 claude
```